An agent that fills in a legacy desktop ordering system gets through its early steps, then fails with an `invalid_request_error` about "many-image requests". The developer is puzzled because each turn adds only one screenshot.

On the Claude API, a request with more than 20 images triggers a stricter dimension limit for every image in it, and the count covers the entire request. All `image` blocks count toward the threshold: those in the newest turn, those resent from earlier conversation turns, and those nested inside `tool_result` content, such as screenshots returned to the computer use tool. One screenshot per step accumulates past 20.

On Claude Models on Google Cloud (Google managed) and Amazon Bedrock, document blocks such as PDFs also count, so an attached price list adds to the total there. Resizing each image so neither dimension exceeds 3,000 px, or keeping to 20 or fewer image and document blocks, satisfies all platforms.